**Putting a plugin back into Claude Tag Bundles**

Clearing a plugin's group settings or `not_available` settings can expose it to more members, yet that step is sometimes needed before a dropped plugin qualifies to be added again. Record the values first, re-add the plugin to all of its Bundles, and then reinstate what you recorded. Restoration through the API isn't possible if your organization has a restriction on changes or if the plugin still fails a condition. These rules cover removed plugins in the beta Claude Tag API, which is limited to Claude Enterprise organizations.